**Q: What's Alan Cowen's prediction for voice AI?**

The Hume AI founder expects voice to become the main way people deal with AI. In Anthropic's case study on Hume, he forecast: "In a few years, voice AI will be omnipresent, serving as the primary interface for human-AI interactions. Voice AIs will have human-level emotional intelligence and indistinguishable voices. They'll speak all languages and be embedded in almost every software product, smartphone, and wearable." This is Cowen's forecast and does not describe current products. The case study says Hume's vision rests on voice's inherent advantages in speed and emotional expression.